**Rakuten's adoption of Claude Code, stage by stage**

Anthropic's case study of Rakuten, the Japanese technology company with over 70 businesses, describes how Claude Code went from evaluation to plans for wider rollout. It gives no calendar dates for these stages.

1. **Evaluation.** Rakuten found that most existing AI coding tools required constant human guidance and couldn't navigate complex, multi-language codebases.

2. **A demanding test.** Machine Learning Engineer Kenta Naruse asked Claude Code to implement an activation vector extraction method in vLLM, an open-source library with 12.5 million lines of code. Claude Code finished in seven hours of autonomous work in a single run.

3. **Commitment to scale.** Once its pilot implementations had succeeded, Rakuten's leadership committed to extending Claude Code access across the company's massive developer organization.

4. **Longer work.** At the time of the case study, Rakuten was widening what it asked of Claude Code. The tool had been handling quick tasks, and the company was moving it toward managing complex, multi-hour workflows, which it expected to become routine parts of development.

5. **The intended result.** Anthropic presents "AI-nization," Rakuten's strategy of weaving AI through its entire business operations, as a blueprint for enterprise transformation. In Anthropic's account, Rakuten is giving thousands of employees access to AI that can code autonomously and significantly augment engineers' capabilities, and in doing so is creating an organization where technical barriers no longer limit innovation.

Stages three to five are reported as a commitment, an expansion under way and an organization being built, not as finished work.